A release engineer runs a multi-stage security analysis and worries that a later stage will build on earlier notes that describe something other than what it was asked to examine.

Step 1 of the Early Reachability Audit, stage 2 of the attack-surface-analysis pipeline in Anthropic's Claude Security plugin, addresses this with the pin. Claude is told to record the pin that its starting instructions give, because every reachability claim in the audit is relative to that pin.

Stage 1 of the pipeline may leave a handoff for stage 2 to consume. When one exists, the order is fixed: Claude compares the handoff's pin with its own before using anything else in the handoff. The comparison therefore comes ahead of any use of the entry points that stage 1 listed, and those entry points are still treated as leads to re-verify against the code.